LAB-Bench is a science benchmark, meaning a standard test for AI models, that focuses on everyday biology research tasks. It contains over 2,400 multiple-choice questions. Answering them requires reading papers and figures, looking things up in databases, and working with DNA and protein sequences. The Claude Academy course AI Fluency for Scientists (beta) describes it alongside three other science benchmarks.